Which instructions apply to a Claude Sonnet 5.6 upgrade depends on how the application uses Claude. An agent that runs on Claude Managed Agents is switched by following that product's separate steps for moving an agent to a new model. Code that calls the Messages API, such as `client.messages.create` in the Python SDK, is the subject of the Claude Sonnet 5.6 migration guide.